# Worked example: admitting one Slack channel through the sample Claude Tag gateway

An admin wants Claude Tag in a single Slack channel to call an internal service through a gateway, the service that verifies Claude's identity token and forwards requests with the organization's own credential. She starts from Anthropic's sample gateway at github.com/anthropics/claude-tag-wif-gateway-sample (Python, Apache 2.0).

In **Gateways** on the **Federated agent access** page she clicks **Connect a gateway**. Without entering an address, she copies **Issuer**, **JWKS URL**, **Subject prefix** and **Control subject** from the **Set your gateway to accept these values** card, notes her organization ID under **Tenant ID for tokens**, and clicks **Cancel**, because registration follows deployment.

The sample speaks plain HTTP, so she terminates TLS in front of it. In `config.yaml` she sets `audience` to `https://gateway.example.com`, the public address she will register. She also gives the Control subject, the reserved identity used only for the console's connection check, a `principals` entry with `allowed_services: []`.

By default the sample admits only subjects listed under `principals`, so she copies the channel's subject from its **Advanced** tab and lists it.

Later the channel is deleted and recreated, which changes its agent ID. Requests now get 403, and the sample logs the new full subject. She confirms that it starts with her Subject prefix before adding it. A logged subject without that prefix must not be added, and a listed one without it must be removed. She may have to repeat the update if the channel is shared with another workspace in her Enterprise Grid or stops being shared.

Had she wanted every agent in the organization admitted, an `organization_principals` entry keyed by the Subject prefix would do that, with the Control subject's exact `principals` entry kept in place.